A platform engineer named Kwame has finished standing up a central service that authenticates developers and forwards their model requests to the company's cloud provider. He has its URL, but he doesn't know where to tell Claude Code about it.

What Kwame built is an LLM gateway, a service between Claude Code and the cloud provider that handles authentication and routing. Claude Code is directed to a gateway through environment variables, and there are five of them:

- `ANTHROPIC_BASE_URL`
- `ANTHROPIC_BEDROCK_BASE_URL`
- `ANTHROPIC_AWS_BASE_URL`
- `ANTHROPIC_VERTEX_BASE_URL`
- `ANTHROPIC_FOUNDRY_BASE_URL`

These are not the proxy settings: `HTTPS_PROXY` and `HTTP_PROXY` configure a corporate proxy, which is a different thing. Once Kwame has set the gateway variable, the `/status` command in Claude Code confirms the provider and base URL that the session is using.